**Q: I build an MCP client. I assumed letting a sampling request use tools from the user's other servers needs a protocol change. Does it?**

Technically no, according to SEP-1577 (Sampling With Tools, created 2025-09-30), which discussed this as an out-of-scope follow-up. A Model Context Protocol client could do it as an implementation detail of sampling, where a server asks the client for a model completion. The end user would allowlist the tools without the server asking for anything, for example in a tool selection UI within the sampling approval flow, with same-server tools auto-enabled by default.

The SEP warned of high potential for privacy leaks or abuse and said a classifier might be needed. If a user approves Gmail MCP tool delegation by mistake, the server gets access to their private emails through sampling.